**Worked example: A text-to-speech incident at Deepgram**

Deepgram sells text-to-speech among its speech products, and Anthropic's case study uses one customer report to show how support changed there with Claude.

**The earlier process.** When a customer reported a spike in text-to-speech errors, an engineer pulled logs and metrics by hand, pieced them together and wrote a response. The data lived in five places, and the engineer fielding the report was not always the owner of the affected service. The exchange often ran for several days.

**The incident.** A customer reported a sustained text-to-speech degradation. A Deepgram engineer pointed the company's incident-response skill at it; that skill is Claude Code with access to Loki and Prometheus.

**The diagnosis.** The skill identified a low-baseline server-side stream error, not an outage, and that diagnosis was correct. It also supplied the exact client-side fix, reconnect-on-1011, and corrected the engineer's earlier guess. The reply went out signed "Sent using Claude."

**The wider support system.** For top accounts, Anthropic among them, Deepgram uses Deephive, an in-house multi-agent support system that an engineer named Jake built with Claude Code. Deephive synthesizes a diagnosis and drafts internal handoffs and customer replies, and anything sent or changed needs human approval. Deepgram moves from root cause to pull request in hours this way.

**Who answers for the result.** Triage that once ran multi-day now returns verified root causes in minutes, while people remain accountable. Every production change at Deepgram carries human sign-off, and every deliverable has one responsible human.